To find out whether the API discarded thinking blocks because they came from a different, unlinked account, a developer has to opt in to a beta report. It covers blocks produced by Claude Fable 5.2 and Claude Mythos 5.2, and it works on two platforms: Claude Models on Google Cloud (Google managed) and the Claude API. Every block dropped before reaching the model then shows up in the response under `input_transformations`, marked `reason: "organization_binding_mismatch"`. The beta header that enables it is `thinking-binding-controls-2026-08-01`.